**What's the reasoning behind the 2, 10 and 4 in the Python refresh sample?**

```python
REQUEST_TIMEOUT = httpx2.Timeout(10, connect=2)
SECOND_REQUEST_DEADLINE_SECONDS = 4  # keep this under the 10-second read timeout
```

In Anthropic's full Linked billing refresh sample (Claude Platform OAuth, beta), these values allow 2 seconds to reach `auth.claude.com`, 10 seconds for an answer, and a second request only within 4 seconds of the first. The 4-second deadline has two jobs. It leaves time for the repeat to arrive within 30 seconds of the refresh token being replaced, after which a repeat ends the connection. It also falls inside the 10-second wait, so by the time a request has timed out the deadline has passed, and that request is never sent again.